Thank-you notes to donors are what a food bank's Ruby app needs next. The developer knows the organization reaches Claude through Amazon Bedrock, and his first draft builds signed HTTP requests by hand.

The Anthropic Ruby SDK has a class for this. After `require "anthropic"`, `Anthropic::BedrockClient` talks to Bedrock's `bedrock-runtime` endpoint, and a first test takes a few lines:

```ruby
require "anthropic"

client = Anthropic::BedrockClient.new

message = client.messages.create(
  model: "global.anthropic.claude-opus-4-6-v1",
  max_tokens: 256,
  messages: [{role: "user", content: "Hello, world"}]
)

puts message.content.first.text
```

`messages.create` returns a message, and the generated words are at `message.content.first.text`. Once the greeting works, he replaces the `content` string with his prompt for the note.

The model here is Claude Opus 4.6. Models numbered 4.6 or lower don't support API version `2026-10-21` on Bedrock, which the latest SDK sends by default, so he installs the last major version before it and pins that version.